**I ran both of Anthropic's Python test loops for Claude moderation, and only one ever says "No issues detected." Did I break the other?**

No, the loops print different things. Each walks through `user_comments`, the list of sample comments. The one for the binary `moderate_message` function branches on the verdict:

```python
if violation:
    print(f"Violated Categories: {', '.join(violated_categories)}")
    print(f"Explanation: {explanation}")
else:
    print("No issues detected.")
```

The loop for the graded `assess_risk_level` function has no such message. It prints the risk level every time and adds the other two items only when they are present:

```python
print(f"Risk Level: {risk_level}")
if violated_categories:
    print(f"Violated Categories: {', '.join(violated_categories)}")
if explanation:
    print(f"Explanation: {explanation}")
```

A comment with no categories and no explanation shows just its risk level there.